Kwame writes a newsletter about developer tools and was drafting a short item on a new Anthropic download. He needed one sentence explaining why the company had bothered to produce it.

Anthropic gave its reason when it released "A complete guide to building skills for Claude" on January 29, 2026. Skills are workflows that a user teaches Claude once so that Claude applies them consistently. Looking at the people interested in them, Anthropic found a common thread: they wanted more detailed guidance on building effective skills, "from planning and structure to testing and distribution," for standalone workflows and MCP-enhanced integrations alike. In Anthropic's words, "We put together this guide to fill that gap." Kwame could therefore report it as Anthropic's response to demand for fuller instructions on skills.